**Reference card: cloud platform clients in the Anthropic Ruby SDK**

Claude can be reached through several cloud platforms, and the Ruby SDK gives each offering its own client class. Most of them depend on one more gem besides `anthropic`.

| Offering | Class | Extra gem | Beta |
|---|---|---|---|
| Claude Models on Google Cloud (Google managed) | `Anthropic::VertexClient` | `googleauth` | |
| Claude Models on Google Cloud (Anthropic managed) | `Anthropic::GoogleCloudClient` | `googleauth` | Yes |
| Amazon Bedrock, `bedrock-mantle` | `Anthropic::BedrockMantleClient` | `aws-sdk-core` | |
| Amazon Bedrock, `bedrock-runtime` | `Anthropic::BedrockClient` | `aws-sdk-bedrockruntime` | |
| Claude Platform on AWS | `Anthropic::AWSClient` | `aws-sdk-core` | Yes |
| Microsoft Foundry | `Anthropic::FoundryClient` | None listed | |

**Workspace settings for the beta clients.** `Anthropic::AWSClient` and `Anthropic::GoogleCloudClient` both come inside the main `anthropic` gem, and both take a workspace ID. Supply it as the `workspace_id:` constructor argument or through the environment. The variable names differ: the AWS client uses `ANTHROPIC_AWS_WORKSPACE_ID`, and the Google Cloud client uses `ANTHROPIC_GOOGLE_CLOUD_WORKSPACE_ID`.

**Foundry settings.** `Anthropic::FoundryClient` is also part of the main gem. It needs a resource and a credential. In code, those are `resource:` and `api_key:`, and an application that authenticates with Microsoft Entra ID gives `azure_ad_token_provider:` instead of `api_key:`. In the environment, the equivalents are `ANTHROPIC_FOUNDRY_RESOURCE` and `ANTHROPIC_FOUNDRY_API_KEY`.

**Reading the gem column.** The two Google Cloud classes share `googleauth`. On the AWS side, `aws-sdk-core` covers two classes, and only `Anthropic::BedrockClient` calls for `aws-sdk-bedrockruntime`.